An embedded telemetry company is porting its drone fleet assistant from Go to Rust. The Go version converted tools from a Model Context Protocol (MCP) server with a helper call, and the engineer cannot find the Rust equivalent.

There is none. Client-side MCP helpers, which convert between MCP types and Claude API types, are offered in the Anthropic SDKs for Python, TypeScript, C#, Go, Java, PHP and Ruby. The Rust SDK lacks them.

Because the fleet server is remote and reachable by URL, the Rust service can still use its tools through the MCP connector, a beta Messages API feature with the beta header `mcp-client-2026-11-21`. Set `mcp_servers` and add a matching toolset:

```json
{
  "mcp_servers": [
    {"type": "url", "url": "https://mcp.example1.com/sse", "name": "mcp-server-1"}
  ],
  "tools": [
    {"type": "mcp_toolset", "mcp_server_name": "mcp-server-1"}
  ]
}
```

No MCP client runs in the Rust code on this path.